Tomás builds training materials for a logistics company and wanted to speed things up by sending Claude three requests at the same moment: pick a safety topic from a list, research it, and write a lesson. The plan stalled at once, because the research request needs to know which topic was picked, and the lesson needs the research.

Subtasks like these are non-parallelizable: they can't run side by side, since each one waits on the one before it. A chaining workflow is the pattern for this case. It splits a large task into smaller subtasks and runs them in sequence, with the work spread across multiple focused requests to Claude.

Tomás therefore sends the topic-selection request first, passes the chosen topic into a research request, and then gives that research to a third request that writes the lesson.